Choosing an execution strategy for parallel tool use, where one Claude API turn holds several tool calls, depends on what the tools do. Operations that are independent and read-only are usually safe to run in parallel, which lowers latency. Tools that have side effects, share state, or depend on ordering might be better run sequentially. The computer use tool and browser use tool leave no choice, since their batched calls always run in sequence.